Claude Sonnet and Claude Haiku models fall into three groups by minimum cacheable prompt length, the shortest prompt that prompt caching will store. Claude Sonnet 5.6, Claude Sonnet 5.5 and Claude Haiku 5.5 start at 512 tokens. Claude Sonnet 5 and Claude Sonnet 4.6 start at 1,024 tokens. Claude Haiku 4.5 starts at 4,096 tokens. The numbers hold wherever each model is offered on the Claude API, Claude Platform on AWS, Claude Models on Google Cloud (Google managed) and Claude in Microsoft Foundry.